**I switched on programmatic tool calling in the Claude API and now I can't follow what's going on, since half the action happens inside a script. How do people debug this?**

Programmatic tool calling has Claude invoke your tools from code running in a code execution container, and a few habits make that flow traceable. Log every tool call along with its result so that you can reconstruct the sequence. Monitor container IDs, which show whether related requests are reusing a container as you intended. Test each tool independently before you enable programmatic calling for it, so you already know the tool works by itself. When you are unsure how a particular call originated, the `caller` field confirms whether it was programmatic.